Chatbots and knowledge base assistants need to work from the same context across many questions. A developer building one on Claude can meet that need by tying responses to a fixed set of information, for example a company's IT support entries covering how to reset a password or connect to a VPN. Among the prompting techniques for increasing output consistency, this one is known as using retrieval for contextual consistency.